Tomasz, a freelance game developer, turned on command isolation in Claude Code and assumed it held on all his computers. On one Linux box, Claude's commands wrote freely to any folder. On his native Windows machine, most PowerShell commands were refused.

Both results fit the default of `sandbox.failIfUnavailable`. His settings contained only this:

```json
{
  "sandbox": {
    "enabled": true
  }
}
```

With `failIfUnavailable` unset or `false`, Claude Code can run commands unsandboxed when the sandbox can't start, for example when Linux lacks `bubblewrap` or `socat`. Native Windows in strict sandbox mode is the exception. Strict sandbox mode turns off Claude's retries outside the sandbox, and Tomasz had selected it. In that case Claude Code refuses PowerShell commands, other than some excluded ones. Setting `failIfUnavailable` to `true` would make Claude Code exit at startup when the platform or dependency check fails.